**My voice bot's replies are only a sentence or two, so surely streaming makes no real difference and `messages.create` is fine?**

It can matter even for short replies. With the Anthropic Python SDK, `messages.create` gives you nothing until the whole reply is ready, whereas `messages.stream` delivers the first tokens much sooner. That lowers perceived latency, meaning the wait the user actually notices. The Claude Cookbook notebook "Low latency voice assistant with ElevenLabs" measured this with `claude-haiku-5-5` at low effort on a brief greeting. The complete non-streamed reply took 1.03 seconds, while the first streamed token came after 0.71 seconds, about 31% less (30.71%). Those numbers come from one sample run, and they compare time to first token with time to full response, not total time with total time.